**I've got both aspell and hunspell installed, I write British English, and I'd like yellow underlines. Can Claude Code's spell check be tuned that far?**

All three are configurable. Claude Code's `spellcheck` setting accepts these fields next to `enabled`, in the same place where you turned it on:

- `checker` picks the program: `aspell`, `hunspell`, or `ispell`
- `language` picks the dictionary
- `color` sets the underline color

This example runs hunspell with its `en_GB` dictionary and underlines in yellow:

```json
{
  "spellcheck": {
    "enabled": true,
    "checker": "hunspell",
    "language": "en_GB",
    "color": "yellow"
  }
}
```

It can go in `~/.claude/settings.json`, a `--settings` file, or managed settings. Keep all the fields together, since Claude Code doesn't combine fields from two places.